An advertising agency's slogan workshop has a panel labeled "Claude's exact thoughts, word for word." A copywriter wants to paste lines from it into client decks, and wonders why the usage figures look larger than a few sentences could explain.

The label is wrong. With thinking `display` set to `"summarized"` on the Claude API, the `thinking` field contains a summary, not the raw thinking. A different model writes it and keeps the key ideas. The model that did the reasoning, Claude Opus 4.8 in this product, never receives that summary. What the API restores on later requests comes from the block's encrypted `signature`.

The usage gap has the same cause: output tokens count the full thinking rather than the shorter summary. The agency should retitle the panel "Summary of reasoning" and take token counts from `usage`, not from the panel's length.